**Fetching prompts and setting a log level from the Inspector CLI**

Modern Model Context Protocol servers opt in to logging per request, so setting a level with its own call applies only to the legacy protocol era. The MCP Inspector CLI client makes that call with `logging/setLevel` and a mandatory `--log-level`. Prompts are handled by two other methods. Retrieving one needs `--prompt-name`, can carry `--prompt-args`, and uses `prompts/get`, while enumerating them needs nothing beyond `prompts/list`.

```bash
mcp-inspector --cli node build/index.js --method logging/setLevel --log-level <level>
```